**Test users and test apps for Linked billing**

Test users let a developer try Linked billing (Claude Platform OAuth beta) on the production app itself, since every new app starts in testing. Registering a separate test app is optional. Such an app has its own connections, test users, status, and operator service account (the account that bills customers). A customer's connection works only with the app they linked, so keep Linked billing on one production app for as long as it's offered.